Whether an organization is fully reconciled in TRES Finance comes down to two values being zero at once: the Running check and the Historical check. Both sit in the Check row, the most important of 12 attribute rows. Under the tres-report-analyzer playbook in the TRES Finance plugin for Claude Code, Claude states that pass or fail result together with the total closing balances for Running Fiat and for Historical Fiat. All of it comes from the Summary tab of the Ledger Reconciliation report.